**Two workflows, one feature: which one gains?**

*Workflow A pulls 20 customer records. Workflow B is a debugging chain where Claude picks each step after studying the last output. Both are multi-step, so both should improve with programmatic tool calling, right?*

Only A is a strong fit. With programmatic tool calling on the Claude API, Claude writes a script that calls your tools in the code execution container (`code_execution_20260120` or later). Fan-out or parallel work across many items, like looking up 20 records or checking 50 endpoints, runs well as one script.

B is a weak fit. In a strictly sequential workflow where each call depends on Claude reasoning over the previous result, the script has no way to skip the trip back through the model. The number of steps matters less than whether the model must think between them.